**Q: Is there an admin control in Claude Desktop for whether artifacts can use devices or show embedded video?**

There is one control for each. Claude Desktop v20.3155.1 (2026-12-24), together with 20.3155.0 published earlier the same day, added two boolean managed keys for artifacts:

- `artifactsDeviceAccessEnabled` allows artifacts to use devices.
- `artifactsEmbeddedVideosEnabled` allows embedded videos in artifacts.

Those are the MDM key names for plist or registry deployment. In JSON, for local-file or bootstrap remote configuration, both go under `artifacts` with shorter names. This example allows videos and doesn't allow device use:

```json
{
  "artifacts": {
    "deviceAccessEnabled": false,
    "embeddedVideosEnabled": true
  }
}
```